A flight-simulator debrief agent fetched telemetry with a tool, sent the results, and that very request pushed the conversation over its cutoff. The developer worries the telemetry fell through a gap and plans to paste it in again.

There is no need. The conversation is a message thread, append-only and stored by the API, with threshold compaction (beta headers `message-threads-2026-08-12` and `compact-2026-01-12`). Although the API stores nothing from the request that hit the trigger, the summary in the `compaction` block spans the entire conversation. That includes the request's new messages, such as `tool_result` blocks.

The new thread can start from an `assistant` message with only the block, without resending them. If the block's `content` is `null`, no summary exists and this doesn't apply. Thread compaction runs on the Claude API, Claude Platform on AWS, and Claude in Microsoft Foundry.